**Q: I've been using Claude Code for a while and I'm curious about the Receipts plugin. How does it actually figure out what I worked on? I assume it has to change or commit something in my repos to track things.**

That assumption is mistaken, since the git commands that Receipts runs are read-only. The plugin works from two local inputs. It reads your Claude Code session transcripts, the records of your sessions stored in `~/.claude/projects`, and it then runs read-only git commands in the projects that those transcripts mention. Cross-referencing the transcripts against your local git history is how Receipts builds its personal Claude Code impact report, which sets out what you shipped, which projects it went to, and each project's share of your usage.